The director of a museum, Eleanor, has a year of ticket and shop revenue in an Excel file. Her trustees don't want twenty charts; they want to know the main point and the evidence behind it.

In the Zebra BI plugin for Claude, the `data-story` skill gives a dataset that shape. It turns the dataset into an IBCS data story told in the conversation, built from three parts: one key message, supporting messages, and one Zebra BI dashboard with a chart for each. The skill takes a CSV or Excel file, so Eleanor's workbook works as input. What she gets is a single headline for the trustees, the points that back it up, and one dashboard holding the matching charts.